A junior analyst at a family office has been asked for a view on Netflix by Friday. His instinct is to tell Claude, "Do a complete valuation analysis of Netflix." That open-ended request hands too many decisions to Claude, so the result might not match his requirements or might rest on inappropriate assumptions.

A plan-first prompt suits this task. It names the ticker and the method, DCF (discounted cash flow), and asks Claude to pause for review:

```
Create a plan for valuing Netflix (NFLX) using DCF methodology. List the data you'll need, calculations you'll perform, and assumptions you'll make. Let me review before you proceed.
```

Claude then lays out the data, calculations and assumptions it intends to use. The analyst sees the planned methodology before execution begins and can change it while nothing has been calculated yet.